How does a Rust client go on receiving session events from Claude Managed Agents (beta) while a reviewer decides whether to allow a tool call? It hands the wait to a separate task. Left inline, the decision would hold up the loop that reads the stream, since that loop handles just one call at once. Long-running custom tools get the same treatment.

```rust
Event::AgentToolUse(call) if call.evaluated_permission == Some(Permission::Ask) => {
    tokio::spawn(async move {
        // wait for the decision on `call`, then send the tool confirmation
    });
}
```

The task comes from `tokio::spawn`, or from `spawn_blocking` if the approval code is blocking.